**Organization-level Remote Control for Claude Code Projects**

Remote Control is the feature through which a Claude Code project thread runs on your own computer, as a Claude Code session in a local folder. On Team and Enterprise plans, it must be on for the organization, and an Owner is the person who turns it on. Until that's done, members on those plans don't have what a local thread requires. Projects, where Claude starts a thread for each task you send, are in public beta.